The Compliance API's effective organization settings endpoint (`GET /v1/compliance/organizations/{org_uuid}/settings`) is the tool for attesting that a linked organization's controls match your documented baseline. It lets you check retention windows, content redaction, single sign-on enforcement, the IP allowlist and session-duration controls. The person or system running the check does not need administrator Console access to do it.